Page content that Claude retrieves from a URL comes back to the calling application in the Messages API response. With streaming enabled, the stream pauses while retrieval runs, and a `content_block_start` event then carries the result, including the fetched URL and a `document` with the retrieved content. The block to look for has the type `web_fetch_tool_result`, and it is produced by the web fetch tool, `web_fetch`.